**Q: Is updating computer use for the 5.2 models just a matter of renaming the tool?**

It takes a bit more than that. For Claude Fable 5.2 and Claude Mythos 5.2, declare `computer_toolset_20260801` in place of `computer_20251124`, and also update your agent loop for the toolset.

The reason is that both models return a 400 error for `computer_20251124` on every platform except Amazon Bedrock. Claude Opus 5 accepts that earlier tool when it's sent with its beta header, so an agent written for Claude Opus 5 can run cleanly today and fail as soon as the model ID changes to `claude-fable-5-2` or `claude-mythos-5-2` outside Amazon Bedrock.